Priya maintains a small web shop, and a few weeks ago she set up several warnings for Claude. One of them now fires constantly during a refactor, and she wants to silence it for a while without opening files herself.

Her warnings are rules from the hookify plugin, which lives in Anthropic's GitHub repository anthropics/claude-plugins-official. Hookify rules are markdown files that define patterns to watch for and messages to show when those patterns match. The plugin includes a configure command, defined in `plugins/hookify/commands/configure.md`, with the description "Enable or disable hookify rules interactively". It works on rules that already exist: it presents them in an interactive interface, and Priya picks the ones whose state should change. The noisy rule is switched off but kept, so she can turn it back on later the same way.